A developer who moved from a very large tech company to a small startup is surprised that her changes now wait days for someone to look at them, and she asks a coworker whether this is normal. Anthropic's case study on Graphite, a developer platform whose code reviewer runs on Claude, suggests it is common. It calls code review a critical bottleneck in modern software development. Big tech companies like Google and Facebook have sophisticated internal tools for it, while most engineering teams struggle with basic GitHub workflows and wait hours or days for feedback. Graphite co-founder Tomas Reimers put it this way: “The open secret in dev tools is that almost every company builds tooling on top of GitHub to improve it for teams.”